Lena administers Claude for a software company on an Enterprise plan. An engineer is pressing her to approve a release-notes tool he adapted and submitted, but she finds she can't approve it, and the request shows a failed check.

That check is Skill and plugin security scanning. On Claude Enterprise plans where it is enabled, every submitted version of a skill or plugin is automatically examined for malicious content. The result appears with the request on the "Requests" tab of Organization settings > Plugins & skills.

A submission that fails the scan can't be approved as it stands, so the next step belongs to the engineer. He has to fix the skill and submit it again. Because scanning applies to each version, the resubmission is checked too, and so is any later update he sends in.